Appending text after your `tool_result` blocks tells the Claude API that the assistant turn has ended. That is a problem in a turn where Claude directly called an Anthropic-run server tool in parallel with your client tool, because the server call is still waiting to run. The turn is closed with the call unresolved, and the request is rejected with status 400 and type `invalid_request_error`. For web fetch, the message reads:

```text
`web_fetch` tool use with id `srvtoolu_...` was found without a corresponding `web_fetch_tool_result` block
```